A small firm operates a gateway that resells Claude API access to other businesses. It tracks buyers in a spreadsheet with numbers like `cust-123`, and its Python developer wants each buyer registered with Anthropic under a recognizable name alongside that internal number.

A user profile, the record that attributes requests to an end customer, holds these details:

```python
profile = client.user_profiles.create(
    name="Example Corp",
    access_type="passthrough",
    external_user_details={"reference_id": "cust-123"},
)
```

Here `name` is the customer company, and `external_user_details` carries the firm's own reference. The `access_type` value `"passthrough"` fits a customer that buys API access from you. For a customer that uses your product, the argument is left out and the default, `application`, applies.

The new profile's ID is in `profile.id`. The developer stores that `uprof_` value on the buyer's record, because the create call isn't idempotent. A company gets one profile, however many people work there.